A brand protection manager at a consumer company watches online abuse against her employer grow faster than her small team can investigate it. She wants to know how a company has used AI agents to run investigations that take longer than a single quick lookup.

Anthropic's on-demand webinar "Long Running Agents: How Outtake built a cyber investigator on Claude" covers such a case. According to the webinar's description, AI is making it cheaper and faster for bad actors to operate online. Outtake's response to that shift was to build a fleet of cyber agents, and the company built this cyber investigator on Claude.

The webinar's title frames these as long-running agents, and Anthropic lists the session under Claude Platform. Because it is offered on demand, the manager can watch Outtake's account at a time that suits her team.